**`inferenceMaxTokensPerWindow` in Claude Desktop on 3P**

`inferenceMaxTokensPerWindow` ("Max tokens per window") caps the input and output tokens each user can spend in one time window. It is an integer of 1 or more, available since version 1.2581.0, and unset means no limit. The key does nothing unless `inferenceTokenWindowHours`, the window length, is also set. Cached tokens are left out of the count, so the key does not cap the bill. A user working on two devices can have a separate count on each.